Porting an advisor setup from the Messages API to Claude Managed Agents (beta) means changing two things. First, there is nowhere to put `max_uses`, `max_tokens` or `caching`, because the Managed Agents configuration lacks those fields. Second, code that handles advice has to read thread events, because no `advisor_tool_result` blocks carry it there. What the Messages API offers as the `advisor_20260301` server tool is, in Managed Agents, the `advisor` member of the `multiagent` block on the agent.